**Expected result of the egress-lockdown test**

The egress-lockdown test in the Claude Agent SDK Kubernetes hosting cookbook opens a socket from an agent pod to `example.com` on port 443, and it is supposed to fail. Calico, the network plugin enforcing the NetworkPolicy, drops the route to anything except the egress proxy. The expected outcome is a non-zero exit with this error, or a timeout:

```
OSError: [Errno 101] Network is unreachable
```

The positive control, which shows that the path through the egress proxy is open, is the earlier curl request to the gateway that returned model output.